Session transcripts are available from Anthropic's Compliance API for Claude Enterprise organizations. You can list the sessions that users run in Claude apps and agents, Cowork and Claude Code among them, and then retrieve each transcript. Local session endpoints cover sessions on users' machines, and remote session endpoints cover sessions such as Cowork started on claude.ai web or mobile. A Compliance Access Key is required.